**Configuration tip: key preserved-thinking settings by model and platform, not globally**

An application that serves several Claude models on several platforms is tempted to set one flag such as "compaction keeps thinking" or "MCP tools may drift". Under preserved thinking, where replayed `thinking` blocks depend on an unedited history, neither statement is true everywhere.

**Compaction depends on the model and the platform.** On-demand compaction (beta `compact-2026-09-04`) has an append-only form that leaves thinking valid in the turns kept afterwards. Five platforms have it: Microsoft Foundry, Google Cloud Vertex AI, Claude Platform on AWS, Claude in Amazon Bedrock (`bedrock-mantle`) and the Claude API. Each supports its own set of models, so default to off:

```python
# Application config: (model, platform) pairs copied from the Availability section
KEEPS_THINKING_AFTER_COMPACTION = set()

def compaction_keeps_thinking(model, platform):
    return (model, platform) in KEEPS_THINKING_AFTER_COMPACTION
```

Fill the set by hand from the Availability section of `https://platform.claude.com/docs/en/build-with-claude/compaction-thinking-blocks`. Leave out anything not listed there, including Claude Mythos 5.1, Claude Mythos 5.2 and Claude Fable 5.2 on Amazon Bedrock. Do not populate it from `capabilities.compaction` in the Models API: that field, read with the beta header, says whether on-demand compaction exists for a model and is silent on whether kept thinking survives.

**MCP tool drift depends on the model.** When the MCP connector's tool list changes between requests, Claude Fable 5.2 thinking blocks treat it as an edit, while Claude Fable 5.1 and Claude Opus 5.5 blocks do not. A setting validated on Claude Opus 5.5 therefore says nothing about Claude Fable 5.2. For each model with preserved thinking, either test the integration or pin the MCP server's tool list where that is supported.